**Explicit markers alongside the top-level field: the two error cases**

Explicit `cache_control` markers (set on content blocks) and the top-level `cache_control` field (automatic caching) can share one Claude API request. The combination is supported, with two documented 400 errors. The first occurs when explicit markers already occupy all 4 breakpoint slots, because the automatic breakpoint needs a slot of its own. The second occurs when the last block has an explicit marker whose TTL differs from the TTL of the top-level field. This valid fragment uses two slots:

```json
"cache_control": {"type": "ephemeral"},
"system": [
  {"type": "text", "text": "<large shared prompt>", "cache_control": {"type": "ephemeral"}}
]
```